A product manager at a fund company has to explain to her sales colleagues the rules by which a benchmark is built. The numbers matter less to her than the method behind them, and she wonders whether MSCI's add-on for Claude has anything on that subject.

Among the 24 tools of the MSCI Connector for Claude, three have index methodology in their names:

```
list_index_methodologies
search_index_methodology
search_index_methodology_stack
```

The first begins with `list` and uses the plural, `methodologies`. The other two begin with `search`, use the singular, and differ only in the `_stack` suffix. These three are separate entries from the connector's index data tools, such as `fetch_index_data` and `fetch_index_timeseries`. To get them, she adds the connector with the "Add to Claude" link at claude.com/marketplace/plugins/msci, bearing in mind that MSCI describes access to its proprietary data and analytics as entitlement-based.